**Checking a channel's access in Claude Tag**

Claude Tag can tell you what it is able to reach from a particular Slack channel. Post this message in the channel to check:

```text
@Claude what can you access from this channel?
```

If the answer shows that the channel lacks a connection you want, an admin can add it. Catch-up summaries are unaffected by a missing connection, since they run on Slack history alone.